**Q: A product manager just pinged me asking whether a feature change affects a review I wrote months ago. Do I need to tell /brief where that review is stored each time I ask?**

No. Once the Legal plugin's `/brief` skill is set up in Claude Cowork, it already knows where your reviews live, because it is the same skill you tailored to your team and may have scheduled for a daily memo. Your prompt only has to carry the question:

```
/brief does [the new request] change our conclusion on [the prior review]?
```

Replace the brackets with the new request and the earlier review. A cited answer comes back in minutes. Read the cited source line for the claim you rely on before you reply.